The owner of a small job shop has just pasted in a new customer request for quote and types, "Roughly how many machine hours is this, and what should we charge?" She has a call with the buyer in an hour.

Claude, working under the `customer-inquiry-intake` skill of the Claude for Manufacturing plugin, is told not to estimate hours or a price at intake. The instruction is to say that this is the step of `quote-build`, another skill in the same plugin, and that it comes after the bid is confirmed.

Intake stops at the registers of missing and ambiguous information, the questions for the customer and a provisional bid/no-bid recommendation. The intake form always leaves the skill with `bid_decision_state: draft`, and only an estimator moves it to `confirmed` or `declined`. That confirmation sits ahead of every costing step.